**Q: I re-graded a saved response from my Claude API eval, nothing changed in the text, and it flipped from pass to fail. What am I looking at?**

That is grader variance, noise that the grader adds on top of model variance. Model variance comes from the model under test producing different outputs. Your output was fixed, so the change came from the scoring step. Running the grader twice on the same output is exactly the check for it, and yours showed a different result.

A grader should be either deterministic or have its variance measured. Since yours is not deterministic, measure the variance, for instance by re-grading saved outputs and counting how often the verdict changes, and report it with the eval's results.